The Box connector, which connects Claude to enterprise content in Box, can be used together with skills that guide how work is done. Its Claude marketplace listing describes two kinds, general-purpose skills and industry-specific skills. They guide common Box tasks and workflows in three named industries: financial services, life sciences and legal.